Yuki attached her inventory app's repository, clicked **Create project**, and stepped away. On her return, Claude had explored the code and posted suggestions, though she had typed nothing.

This happens on a first Claude Code project (public beta on Pro, Max, Ultra, Team, and Enterprise plans). Claude takes a turn of its own right after creation unless a message is sent first, and that turn uses the plan. Claude may start one thread, a worker session, that explores the repository and proposes next steps, if the project has a repository it can read. It may also post **Setup recommendations**: repositories to add and scheduled tasks to create.

Every recommendation is on by default. Yuki turns off the unwanted ones, then clicks **Update setup** to add the rest. She could also ignore them and describe work herself.